**Quick worry before I reuse this code: will sorting the build-dashboard table reorder my underlying array? And why is nothing sorted when the page first loads?**

Your array keeps its order. The `sortTable` function in the build-dashboard skill (data plugin, Anthropic's anthropics/knowledge-work-plugins repository) spreads the rows into a copy and sorts that copy. It compares values with `<` and `>`, and negates the result when the direction is descending:

```javascript
const sorted = [...data].sort((a, b) => {
    const aVal = a[field], bVal = b[field];
    const cmp = aVal < bVal ? -1 : aVal > bVal ? 1 : 0;
    return sortDir === 'asc' ? cmp : -cmp;
});
render(sorted);
```

As for the first load, `renderTable` starts with `let sortCol = null;` and finishes by calling `render(data)`, so the rows appear unsorted until someone clicks a column header.